**`AllowAnthropicCMEKCrypto`, workspace-limited version**

The `AllowAnthropicCMEKCrypto` statement below limits an AWS KMS key, used as a customer-managed encryption key (CMEK) on Claude Platform, to named workspaces. Substitute your Anthropic organization ID for `<ORGANIZATION_UUID>`. In the array holding `<COMPARTMENT_UUID>`, list the compartment ID (workspace identifier) of every workspace that uses the key.

```json
{
  "Sid": "AllowAnthropicCMEKCrypto",
  "Effect": "Allow",
  "Principal": {
    "AWS": "arn:aws:iam::915198916910:role/anthropic-cmek-client-us"
  },
  "Action": ["kms:Encrypt", "kms:Decrypt"],
  "Resource": "*",
  "Condition": {
    "StringEquals": {
      "kms:EncryptionContext:anthropic:org_uuid": ["<ORGANIZATION_UUID>"]
    },
    "StringEqualsIfExists": {
      "kms:EncryptionContext:anthropic:compartment_uuid": ["<COMPARTMENT_UUID>"]
    }
  }
}
```